The team behind a customer-support chatbot service has checked its business customers against Anthropic's criteria for zero data retention (ZDR). Some passed and some did not. The developer now wonders what to do with requests from the businesses that failed, and whether the result matters for every Claude model.

On Claude Platform, the end-customer eligibility check covers only certain models. An end customer is a customer of the platform, here each business that uses the chatbot service. For a model that the check covers, the rule is firm: end customers who aren't eligible must get standard data retention. The developer therefore confirms which of the service's models fall under the check, and on those models serves the businesses that failed with standard retention.